# Why an agent pays for tokens it never uses

An agent calling the Claude API sends its tools, instructions and history as input, and much of that input has no effect on what Claude answers. Removing it seldom lowers output quality. It does not always lower the bill, though: some of the techniques below saved nothing when Anthropic measured them. The waste comes from two places, and Claude Platform has a group of features for each.

**Content that should never have entered.** Input trimming stops it at the door.

- Fetched web pages carry boilerplate, which dynamic filtering in the web fetch tool keeps out.
- Images for vision can be larger than needed, and image resizing right-sizes them.
- Raw tool results pile up. With programmatic tool calling, Claude makes several tool calls from code and only the filtered result reaches the context. That feature's documentation reports 24% fewer input tokens, and a higher score, on agentic search benchmarks.
- Tool definitions count as input on each turn, and a few MCP servers can contribute hundreds. Marking the extras `defer_loading` lets tool search load them when needed. The 3 to 5 tools used most often should stay loaded so that Claude can call them with no search step.

**Content that was useful once.** Context lifecycle management removes it later. Context editing clears stale tool results, and automatic compaction, triggered at a threshold, keeps a long loop from hauling its full history forward.

The second group depends on session length. Anthropic tested it with an issue-triage agent on an earlier model without preserved thinking. On a 20-issue run, context editing, compaction and a prune written in the agent's own code saved little or nothing. On the long run, compaction took 32% off the cost and the prune 39%.